**List Academy Enrollments results can shrink without notice**

List Academy Enrollments, the Claude API endpoint `GET /v1/organizations/academy/enrollments`, does not guarantee that an enrollment stays in its results. An enrollment, which is one member's progress in one Claude Academy course, can leave the list without notice. Two examples are a member leaving the organization and a member deleting their Claude Academy data. The endpoint accepts an Admin API key with the `read:academy` scope and is offered only to Claude Enterprise organizations that do not have HIPAA readiness enabled.